**`dependencies` and hook order in Claude Code mods**

The `dependencies` list in a Claude Code mod's manifest affects ordering among the mods you install: a mod runs before every mod it names there. Because hooks on one event form a chain in which earlier hooks see the event first, the mod that declares the dependency gets the event ahead of the mod it depends on. Inside a single module, the order comes from the code itself, since hooks run in the sequence in which `register` called `on`, the function that registers a hook.